**Hoping for an unreleased model**

Physicist Noor Rahman is planning a study and wonders whether being accepted as a research grantee by Anthropic would let her try experimental Claude models before the public sees them. She has started writing her methods around that hope.

Anthropic's AI for Science Program will not provide this. It gives researchers in academia and nonprofit organizations free API credits for the standard Claude model suite, and it does not extend access to non-standard, non-public or experimental models. Anthropic keeps this limit to maintain the sustainability of a free, high-volume program. Non-standard or nonpublic model access is reserved for a very limited number of pre-deployment testing partnerships, and those partnerships are not part of AI for Science.

Noor should design the study around standard models. Anthropic says it continually evaluates its offerings and may consider expanding access to additional models in the future.